List Connectors, Get Connector and List Connector RBAC Roles are three read endpoints for an organization's Connectors in the Claude API's beta Organization reference. List Connectors returns the Connectors with the most recently added at the top. Get Connector retrieves one of them by ID. List Connector RBAC Roles takes one Connector and shows what each of the organization's RBAC Roles grants for it.

```
GET /v1/organizations/connectors
GET /v1/organizations/connectors/{connector_id}
GET /v1/organizations/connectors/{connector_id}/rbac_roles
```